An analyst adapting Anthropic's fraud-review example wants each stored verdict to carry an extra field. Before editing, he asks where the layout of those records is defined and what else depends on it.

In the "Fraud Review Agent with MongoDB Atlas and Claude Managed Agents" cookbook, the layout comes from the decision/audit document shapers in `tools.py`. That module belongs to the `mongodb_on_cma` package in the claude-cookbooks repository, and it holds the shapers alongside its MongoDB Atlas setup code. The shapers are shared by two users. One is the notebook's `record_decision` handler. The other is the AP2 module, `ap2_mandates.py`, which does mandate signing and verification for AP2, the Agent Payments Protocol. He should therefore make his change in `tools.py` and review both the handler and the AP2 module, since each relies on the same shapers.